Thinking depth under the Claude API's adaptive thinking (`thinking: {"type": "adaptive"}`) is chosen as a named level, not as a number of tokens. The scale starts at `low`, the least thinking, and rises through `medium`, `high` and `xhigh` to `max`, the most. Before choosing either of the top two levels, check that the model supports it, because support for them varies by model. The level is the value of the `effort` parameter, which sits inside `output_config` and not inside `thinking`, as in `output_config: {"effort": "medium"}`.